**Onboarding letter to a new teammate: our transit data helper on the Claude API**

Welcome aboard. Before you open the repository, here is why our helper relies on two particular Claude Platform tools.

City agencies publish ridership tables at addresses that we keep in a list. Since we already know exactly which pages matter, we give Claude the web fetch tool, which fetches specific URLs and reads their content. That tool exists to add live web content to Claude's context, so the figures in front of Claude are the ones on the page at the time of the fetch. If you ever limit it with `allowed_domains`, write bare domains such as `example.com`. Web fetch matches on the domain only, and an entry with a path never matches a fetch URL.

Reading a table is only half of the work, so we also use the code execution tool. With it Claude runs code, in Python or in Bash, and either language executes inside a sandboxed container. Three kinds of work are supported this way, and we need each of them:

- **Analyzing data.** Claude computes month-over-month changes in ridership.
- **Generating files.** The cleaned table becomes a file for the planners.
- **Iterating on a solution.** When a parsing script trips over a merged header row, Claude can revise the script and run it again.

You should know one version rule. The `_20260209` and later versions of web fetch use code execution internally for dynamic filtering, and the API provisions it automatically. When we include our own code execution tool next to those versions, it has to be `code_execution_20260120` or later, because the API rejects older ones in that combination.